**Hitting the tool use or compaction limit while scripts work**

Reaching the limit on tool use or on compaction stops the turn, yet it doesn't cut off work already under way. On the primary thread of a Claude Managed Agents (beta) session with async tools, open scripts can go on making calls, and sending a message afterward won't end them. To recognize these two cases in code, look for the error names: the tool use limit reports `tool_use_limit_reached_error`, while the compaction limit reports `compaction_limit_reached_error`.